A company building a help-desk bot for its accounting software wonders whether the bot should have helper agents behind it. Customers ask one question, and the bot replies.

Claude Managed Agents (beta) offers two ways of using other agents: a roster (`subagents.predefined_agents`, agents that take delegated tasks) and dynamic workflows (background runs of many agents in phases). This bot needs neither. The same goes for simple or single-step agents, and for any agent that answers one question at a time when answering needs no fan-out.

Two variations change the choice. If the bot delegates a question's reading, such as several long manuals, to copies of itself, it fits a roster with workflows off, written `workflows: {"type": "disabled"}` in the `multiagent_20261001` block. If the company wants a real team of helpers or specialists, workflows should be enabled. That block type isn't available on Amazon Bedrock.